A startup's CTO is sketching a roadmap and wonders which came first at other software companies: AI features for customers or an AI assistant for employees. At GitLab, the customer-facing work came first. Anthropic's Claude Enterprise case study on GitLab says the company initially integrated Anthropic's API, the programming interface for calling Claude from software, to add Claude to its product offerings.

From there GitLab steadily expanded its use of Claude across the organization. The later step was adopting Claude for Work, which brought AI capabilities to internal GitLab team members across a variety of functions. GitLab saw potential on both tracks: the Anthropic API for transforming its product offerings, and the Claude Enterprise plan for transforming its internal processes.